**Troubleshooting: the eval score climbed every round, but the gain is hard to trust**

*Symptom.* A developer has been improving a Claude-powered app against a fixed eval, a practice called hill-climbing. The score rose round after round, yet nobody can say whether the app is really better or why.

*Cause 1: the tuning cases and the scoring cases are the same.* Tuning on the cases that also produce the score is a central pitfall of hill-climbing, because it lets a developer fool themselves. Gains on the cases that were read during iteration belong to the process. The result to report is the test-set delta, which is the difference between the final score and the starting score on a test set that was kept apart from the tuning.

*Cause 2: the changes were chosen from summary statistics.* A pass rate or an average invites pattern-matching. The actual transcripts, meaning the recorded exchanges of each eval run, show what went wrong in a case, and reading them matters more than studying the aggregates. Open the failing transcripts before deciding on the next edit.

*Cause 3: effects cannot be traced to changes.* A disciplined hill-climb knows which change produced which effect and keeps a clean record of everything that was tried. When that record is missing, a rising score cannot be credited to any particular edit.

*Where to look.* If the loop was run through the `/claude-api hillclimb` workflow, the detailed findings are in `report.html` and `narrative.md`. The chat messages in that workflow are deliberately brief, so those two files are the place to start the investigation.